To find out whether credentials issues stand between a user and a Kubernetes cluster, the user can open a standard terminal and run `kubectl get pods`, a command of kubectl, the Kubernetes command-line tool. That step is recommended when errors occur. The ordinary verification is a request to Claude, either to list the user's pods or to create a test deployment. Both pieces of advice come from the claude.com marketplace listing for the Kubernetes MCP Server.